A staff bioinformatician at a core facility annotated a client's samples using an atlas she already had on disk, built from a different organ. The client writes back that the assigned cell names are simply incorrect.

Anthropic's bio-research plugin addresses this in its scvi-tools skill. The skill's reference on scANVI reference mapping, which predicts cell types in query data from a model trained on an annotated reference, gives one cause for wrong predictions: the reference doesn't match the tissue. Its solution is to use a tissue-appropriate reference.

So she swaps in an atlas from the client's tissue and repeats the mapping. With the `transfer_labels` function defined in `label_transfer.md`, where `adata_ref` now holds the matching atlas, the call is:

```python
adata_annotated, ref_model, query_model = transfer_labels(
    adata_ref,
    adata_query,
    cell_type_key="cell_type"
)
```

The same file suggests validating predictions with known markers, such as `CD3D` and `CD3E` for T cells.